**A slash in an MCP server name becomes `%2F` in the request path**

A server name like `io.modelcontextprotocol/everything` contains a slash, and it cannot go into an MCP Registry request path as written. Its required form there is `io.modelcontextprotocol%2Feverything`, as in this call that lists the server's versions:

```bash
curl "https://registry.modelcontextprotocol.io/v0.1/servers/io.modelcontextprotocol%2Feverything/versions"
```

The rule behind this is that the MCP Registry REST API (in preview) requires URL encoding of path parameters, among them `serverName` and `version`.